A batch job that asked Claude Sonnet 5.5 for very long outputs can start failing once it targets Claude Sonnet 5.6. If its `max_tokens` value (`MaxTokens` in C# and Go, `maxTokens` in Java and PHP) exceeds the standard limit, the newer model returns an error, and the value has to come down to fit. The higher ceiling on the older model came from a beta header that has no effect on Claude Sonnet 5.6: `output-300k-2026-03-24`.